Ahead of a release, a QA engineer wants one request that runs every test, shows which code has none and then helps close the gaps. The `code-quality` example plugin in the plugin-structure skill (plugin-dev plugin for Claude Code, repository anthropics/claude-plugins-official) sketches this in `commands/test.md`. The command tells Claude to work in four steps: identify the test framework (Jest, pytest, RSpec, etc.), run all tests, generate a coverage report and identify untested code. Once testing is complete, the instructions have Claude offer three follow-ups, which leaves the choice with the engineer:

```markdown
After test completion, offer to:
- Fix failing tests
- Generate tests for untested code (using test-generator agent)
- Update documentation based on test changes
```

The second option uses `test-generator`, an agent in the same plugin whose job is producing test suites. He can adapt this file for his own command.